**Handover conversation: inheriting the nightly plugin audit**

**New owner:** What does this job do?

**Previous owner:** It uses the Plugins API for our Claude Enterprise organization. It pages through `GET /v1/organizations/plugins?limit=100` until `next_page` comes back `null`, flags plugins by `reach` and `content_scan`, and downloads flagged versions for review. If needed, we then take a plugin away from members, either the reversible way, which exists for organization-owned plugins, or the permanent way.

**New owner:** Why does the `reach` check say "not `contained`" instead of naming values?

**Previous owner:** That's the stricter form. The basic one catches only `remote`, such as a plugin declaring an MCP server or a CLI. Ours also picks up `privileged`, `null`, which means unclassified, and any value added in future. Neither form is perfect, because the stored value can understate an older version's reach.

**New owner:** There's a switch for null scans.

**Previous owner:** It flags plugins with no completed scan reported, where `content_scan` or `content_scan.assessment` is `null`. Be careful enabling it where content scanning is off, since it can flag every plugin.

**New owner:** Do we fetch each flagged version nightly?

**Previous owner:** No. A version's files are fixed, so one we've reviewed is skipped until its `content_scan` changes.

**New owner:** Then a night when everything reads `scan_unavailable` would trigger mass downloads.

**Previous owner:** It shouldn't. When every scanned plugin in a response reads that way, results might be unavailable, so we skip the scan tests for those plugins that run and don't treat it as a change. We do flag a plugin that shows it while others don't, or across several consecutive runs.